Leaving Claude Code to run with nobody watching, either by passing `--dangerously-skip-permissions` or by using auto mode with its action-reviewing classifier, calls for a boundary wider than shell commands. The built-in sandboxed Bash tool alone is not sufficient for fully unattended runs in either mode. Begin instead with one of these: the sandbox runtime, which is a beta research preview, a container or VM of your own, or the preconfigured dev container.